On a Saturday afternoon, Tomás is prototyping a booking app for his sister's yoga studio. He wants to try a sign-in flow right now, but he hasn't registered with the authentication vendor and doesn't want to stop coding to do so.

The vendor he is considering is WorkOS. According to the WorkOS plugin listing in the Claude marketplace, WorkOS AuthKit can be set up with no WorkOS account at all. One command does it:

```
npx workos@latest install
```

The listing says this command provisions an environment that the user can claim later. For Tomás, that reverses the order he expected: the environment is created first, and claiming it comes afterward. He can run the install today and leave the claiming step for another time. The same plugin also covers SSO, Directory Sync, RBAC, Vault, Audit Logs, migrations, and API references.